**Two ways for the over-broad scope check to pass**

Asking for more access than an agent is entitled to should either be refused or trimmed. In self-hosted Claude Managed Agents, you test this by building a separate vault with a credential that adds a real scope denied to the otherwise allowed agent. A refusal appears in the servers' logs for the session as `grant_refused` under `cause` and `invalid_scope` under `answer`. Lacking that, the only passing outcome is the administrator's confirmation that the token went out minus the scope. This is the scope test for workload authorization grants (beta).